**Tracing where encrypted search data came from**

Kenji, a mobile developer, asks Claude Code to look things up on the web several times a day. When he hits `Failed to decrypt web search result content`, he suspects those lookups and considers asking Claude to stop searching altogether.

Claude Code's own WebSearch tool is an unlikely cause, because it records search results as plain text. The encrypted blocks come from the Claude API's hosted web search tool, whose results carry fields only the API can read. Those blocks usually reach a Claude Code conversation through a proxy or LLM gateway that ran hosted web search itself.

Kenji's company does put a gateway between Claude Code and the API, so he reports the decryption error to the team that operates it. To keep working in the meantime, he can run `/clear` to start a conversation that doesn't carry the encrypted content.